Reacting to a new task in Claude Code became possible through a dedicated hook on March 26, 2026, the release date of version 2.1.84. The trigger is the creation of a task by way of `TaskCreate`. A user who wants a hook to run at that moment attaches it to the event named `TaskCreated`.